**Q: Packed calendar. How does the Common Room weekly brief cope with a heavy week of meetings?**

The threshold is 7 or more meetings in a week. At that point, the briefing guide for the weekly-prep-brief skill in the partner-built Common Room plugin tells Claude to ask the rep a question with two options: prioritize full research for specific accounts, or run abbreviated prep for all of the meetings. The guide also sets a default, which is full research for strategic accounts. It describes a strategic account as large with high ARR (annual recurring revenue), and full depth for such an account covers the account and all attendees.